**Group and role claims for a Claude Desktop bootstrap server**

Group and role claims let a Claude Desktop bootstrap server, the HTTPS endpoint that returns per-user configuration, see a caller's membership. Microsoft Entra ID leaves `groups` and `roles` out of access tokens by default, though `oid` is always present. To add them, enable the groups claim under App registration → **Token configuration**, or define **App roles** and assign users via **Enterprise applications**. On Okta, create a custom authorization server with an audience that the bootstrap server validates, and add a `groups` claim with a group filter to it.